A graduate student named Theo has finished his thesis and wants to close his Claude account. Months of brainstorming with Claude are stored there, so he has started copying chats one by one into a notes file on his phone.

Claude offers a better route: a data export. Theo should export his Claude data on web or desktop, and he should do it before he deletes the account.

The order matters because deletion is permanent. After it, he no longer has access to his conversations, projects or other saved data, and the account cannot be recovered. His plan should be to open Claude on the web or desktop, export the data, and only then delete the account.